`tool_reference`, `mcp_tool_reference` and `mcp_toolset_reference` are the reference forms in a `compaction` block's `tool_changes` under the Claude API's compact-2026-09-04 beta. A `tool_reference` gives the `name` the model uses to call one tool, either declared in `tools` or defined by an earlier `tool_addition` block. An `mcp_tool_reference` gives a `server_name` and the MCP (Model Context Protocol) tool's `name` on that server. An `mcp_toolset_reference` covers every tool in the named server's toolset.

```json
[
  {"type": "tool_reference", "name": "get_weather"},
  {"type": "mcp_tool_reference", "name": "search", "server_name": "my-server"},
  {"type": "mcp_toolset_reference", "server_name": "my-server"}
]
```